The trace viewer of a smart-greenhouse controller is crowded. A background loop asks Claude to label sensor readings every few minutes, and those records bury the ones the developer cares about: growers asking for advice. She has started writing a filter to drop the unwanted records before export.

A second client is simpler than a filter. The Anthropic Java SDK turns OpenTelemetry tracing off for one client when `false` is passed to `.openTelemetry(...)` on its builder:

```java
var adviceClient = AnthropicOkHttpClient.fromEnv();
var quietClient = AnthropicOkHttpClient.builder().fromEnv().openTelemetry(false).build();
```

The sensor loop sends its calls through `quietClient`. The growers' questions go through `adviceClient`, which is traced with the tracer provider (the object that creates spans, the records of traced work) that the application registered before the first call to be traced.